To sign a Zoom Video SDK token on a Node.js server, the Zoom plugin for Claude passes the claims object and the SDK Secret to a signing call that specifies HS256. A missing user identifier is handled with `user_identity: userIdentity || ''`, so that claim falls back to an empty string. The `jwt` object making the call comes from the `jsonwebtoken` package.

```javascript
const jwt = require('jsonwebtoken');

jwt.sign(payload, sdkSecret, { algorithm: 'HS256' });
```